**Huge monorepo here. I've been told Claude Code can handle it if we set it up carefully. True?**

That's correct. Anthropic's article "The path to an AI-native SDLC" (software development lifecycle) says Claude Code will work on a very large monorepo, with the condition that a larger repo calls for more careful setup. Its first recommendation is to begin with one package or subsystem. Launch Claude from that package's directory, which makes it load both the local `CLAUDE.md` and the shared root file. The article refers readers to Anthropic's large codebase guide for the settings.